To let federated developers call only approved Claude models in Amazon Bedrock, an administrator settles two questions on an IAM role. What the role may do is set in its permissions policy, which limits `bedrock-mantle:CreateInference` to the allowed model ARNs. Which identity provider it trusts (AWS Identity Center, OIDC or SAML) is set in its trust policy. This is the administrator's half of the IAM assumed roles path for Claude in Amazon Bedrock.